When invoked, `/claude-api managed-agents-secure` gathers its inputs in order. Fetching the guide "Secure your Managed Agents deployment" comes first. Reading follows: the agent itself, the agent's recent sessions, its scheduled deployments, and the environments and vaults that those use. The subcommand is provided by the `claude-api` skill bundled with Claude Code and applies to agents on Claude Managed Agents (beta). Reads of the agent go through the `ant` CLI, and nothing is modified along the way.